**Q: I opened `examples/run1-webshop` in anthropics/oncall-kit expecting something about build pipelines. Why is it about a shop's checkout?**

The example avoids CI on purpose. The `examples/run1-webshop` directory in the GitHub repository anthropics/oncall-kit holds a complete, fictional setup run for a `#checkout-oncall` channel at a made-up web shop. Its README calls it a payments/checkout on-call, "deliberately **not** CI", chosen to show that the kit discovers a team's own failure classes rather than assuming CI's. In the fictional run, the final classes are `card-declines`, `webhook-lag` and `checkout-latency`, with 6 incidents left uncategorized. The files in the directory are the artifacts that the setup phases produced, and the README puts total human time across all five phases at about 2 hours.